**How to run the corporate-legal integration-management skill**

The integration-management skill, a post-closing M&A tracker in the corporate-legal plugin of Anthropic's anthropics/claude-for-legal repository, is driven by flags. Its argument hint reads:

```
[--init | --contracts | --report | --update | --export [--format csv|table] [--section all|consents|contracts|workplan]] [--deal [code]]
```

1. **Initialize.** Run the command below. This mode reads the purchase agreement, builds the phased workplan and consent tracker, and creates the tracker file.

```
/corporate-legal:integration-management --init [--deal [code]]
```

2. **Bring in contracts.** Use `--contracts` to import a contract list from a repository or an upload. The list is then tiered and classified.
3. **Record progress.** Use `--update` for a manual update or to have an uploaded status document parsed.
4. **Report.** Use `--report` to generate a status report.
5. **Export.** Use `--export`, choosing `csv` or `table` with `--format`, and `all`, `consents`, `contracts` or `workplan` with `--section`.

The `--deal` flag, followed by the deal code, specifies which deal the command concerns. State is kept in this file:

```
~/.claude/plugins/config/claude-for-legal/corporate-legal/deals/[code]/integration-tracker.yaml
```

After any write, the skill has Claude show a summary of changes and surface new flags.

A question about matters may come up. The skill tells Claude to check `## Matter workspaces` in the practice-level CLAUDE.md. Workspaces are disabled by default for in-house users, and the skill then relies on practice-level context. When they are enabled and no matter is active, Claude is to ask which matter applies, and the user either runs `/corporate-legal:matter-workspace switch <slug>` or says `practice-level`. Another matter's files are never to be read unless `Cross-matter context` is `on`.